**How a vault credential's access token gets refreshed**

Refreshing an MCP OAuth access token involves a URL to call, a client ID, a scope for the request and a resource indicator. The Anthropic Terraform provider (public beta) reports them as `token_endpoint` (marked Sensitive), `client_id`, `scope` and `resource`, alongside a nested attribute named `token_endpoint_auth`. For credentials that support token refresh, the `anthropic_beta_vault_credentials` data source places all five under `items.auth.mcp_oauth.refresh`.

```text
refresh
  client_id            (String)
  resource             (String)
  scope                (String)
  token_endpoint       (String, Sensitive)
  token_endpoint_auth  (Attributes)
```